Amara administers Claude for a consulting company and manages its settings in a web console instead of editing device profiles. Her director asks where to decide whether staff get the single tab that combines quick chats with longer agentic tasks.

That tab comes from Unified Claude in Claude Desktop on third-party platforms (3P), and in the Enterprise Admin Console it has its own switch. Amara finds it like this:

1. Open **Organization settings**.
2. Under **Desktop 3P**, go to the **Capabilities** page.
3. Under **Allowed surfaces**, find the **Unified Claude** switch.

The switch is the control for deployments that use the Enterprise Admin Console. Organizations that configure the app through MDM or a bootstrap server control the same feature by setting the `desktopHome` key.